While reviewing an internal admin tool, Kwame notices that its call for removing Claude add-ons sends a beta header, and he wonders whether he can strip it out. The tool serves a Claude Enterprise organization and calls the Plugins API's Delete Plugin endpoint.

He can drop it. The header `anthropic-beta: ce-plugins-2026-09-01` is accepted on this endpoint but is not required. There is one condition: a request without that header must send `anthropic-version`. This form meets the condition:

```bash
curl https://api.anthropic.com/v1/organizations/plugins/$PLUGIN_ID \
    -X DELETE \
    -H 'anthropic-version: 2026-10-21' \
    -H "Authorization: Bearer $ANTHROPIC_API_KEY"
```

If Kwame leaves the beta header in place, it is still accepted. What he must avoid is sending neither header. The key in the example has to be an Admin API key with the `write:plugins` scope, and the deletion it performs is permanent.